**Q: I'm building a little chat tool in Python with the Claude Agent SDK, and I want follow-ups like "what about that city?" to make sense to Claude. How do I keep the conversation going?**

Use one `ClaudeSDKClient` and make all of your calls inside the same `async with` block. Each turn is an `await client.query(...)` followed by its own `async for message in client.receive_response()` loop. The client reuses the same session, which retains earlier context, so "What's the population of that city?" is understood after "What's the capital of France?".

```python
import asyncio
from claude_agent_sdk import ClaudeSDKClient


async def main():
    async with ClaudeSDKClient() as client:
        await client.query("What's the capital of France?")
        async for message in client.receive_response():
            print(message)

        await client.query("What's the population of that city?")
        async for message in client.receive_response():
            print(message)


asyncio.run(main())
```

The standalone `query()` function differs: it starts a new conversation on each call unless you pass `continue_conversation=True` or `resume` in `ClaudeAgentOptions`.